To review which hooks the current Claude Code session loaded, run the `/hooks` command. Problems with hooks surface in three ways when Claude Code starts: a loading failure points to invalid JSON in hooks.json, warnings point to missing scripts, and syntax errors appear in debug mode. The plugin-dev hook-development skill describes these outcomes as the result of the hook validation that Claude Code carries out at startup.